**Thirty minutes, ten minutes, two hours: Claude Code's background clocks**

Thirty minutes is the default allowance for a background Bash or PowerShell command in an unattended Claude Code session, measured from entry into the background. It drops to 10 minutes when a `-p` run takes its prompt as text instead of through `--input-format stream-json`. Claude can pass its own `timeout` alongside `run_in_background`, capped at 2 hours. A foreground command moved at its timeout gets the default from the move, or the unused part of a `timeout` requested beyond the foreground ceiling if longer, also capped at 2 hours. Together these form the background time limit.